Marisol maintains a handful of custom shortcuts for Claude Code that her web agency's developers are about to start using, and she wants a plan for checking them before handing them out. Those shortcuts are slash commands: Markdown files invoked by name, such as `/my-command`.

The command-development skill, part of the plugin-dev plugin in Anthropic's claude-plugins-official GitHub repository, includes a reference file written for this stage: `references/testing-strategies.md`. It gives strategies for testing slash commands before deployment and distribution.

The file states its reasoning up front. Testing ensures that commands work correctly, handle edge cases and provide a good user experience, and "a systematic testing approach catches issues early and builds confidence in command reliability." Marisol can open the file and work through its testing levels in order, beginning with syntax and structure validation.